Because Google makes its OpenID Connect (OIDC) discovery document public, Anthropic can validate Google-signed identity tokens directly through standard OIDC discovery, with no extra Google Cloud configuration. A team federating Google Cloud workloads to the Claude API with Workload Identity Federation therefore registers a federation issuer that points at Google's URL and sets the `jwks` type to `discovery`:

```json
{"name": "gcp", "issuer_url": "https://accounts.google.com", "jwks": {"type": "discovery"}}
```

These values work in the Claude Console wizard and in the Admin API.